Client-side MCP helpers, shipped with the Anthropic SDK, are the route for Model Context Protocol (MCP) needs that go beyond tool calls on a remote server. Use them when an application needs MCP prompts, needs MCP resources, or wants more control over the connection with the base SDK. The application runs its own MCP client, and the helpers convert what it receives into Claude API types. The alternative, the `mcp_servers` API parameter of the beta MCP connector, is intended for remote servers accessible by URL where tool support is the only requirement.